Retrieving a Zoom user's own call recordings, looking one up by call ID, and downloading the recording or its transcript are the four operations that the Zoom plugin's classic OAuth scopes reference, in anthropics/knowledge-work-plugins, places under `phone_recording:read`. Viewing all users' recordings brings two more APIs, Get call recordings and Get meeting recordings, for six in total. That wider classic scope is `phone_recording:read:admin`.